Where should a receiver look for the JWT that names the calling agent? For MCP calls from self-hosted Claude Managed Agents, there are two possible places. It can arrive with a `Bearer` prefix, as `Authorization: Bearer <token>`, which happens when the MCP server entry uses the `auth` field. It can also arrive unprefixed in `Agent-Identity-Token`, while `Authorization` carries the vault credential the same way it would for an entry using neither field. The unprefixed arrangement comes from the `agent_token_header` field.